**Q: At what point in a request's life does the Claude Compliance API get involved? I pictured it sitting between the user and the model.**

It doesn't sit in that path. The Compliance API comes in afterward: it retrieves records of activity that has already taken place, so it offers no moment at which to stop a prompt.

The feature you pictured is inference hooks, which act inline. With inference hooks, each governed prompt goes to your organization's AI security server before inference runs, and that server can deny the prompt in real time.

A quick way to pick: if the decision must be made before the model processes a governed prompt, use inference hooks. If the job is looking up what happened, use the Compliance API, whose endpoints live under `/v1/compliance/*`.